Kwame, a student volunteer, is writing a small Node server with Express so his debate club's site learns when its Zoom practice rounds change. He needs to confirm that each incoming message really came from Zoom, and he isn't sure whether to check the parsed JSON or the body exactly as it arrived.

According to the "Meeting + Webhooks + OAuth Refresh Orchestration" guide in the partner-built Zoom plugin (anthropics/knowledge-work-plugins), an Express app should capture the raw request body in `express.json({ verify })` and use that raw body for signature verification. The body is part of the message that the guide's `verifyZoomSignature` hashes with HMAC-SHA256 and compares to the `x-zm-signature` header:

```ts
const ts = String(req.headers['x-zm-request-timestamp'] || '');
const sig = String(req.headers['x-zm-signature'] || '');
const rawBody = (req as any).rawBody || JSON.stringify(req.body);
const msg = `v0:${ts}:${rawBody}`;
const expected = `v0=${crypto.createHmac('sha256', secret).update(msg).digest('hex')}`;
return sig === expected;
```

With the raw body stored as `req.rawBody`, the check uses it rather than the `JSON.stringify` fallback.